`user-profiles-2026-08-18` is the beta header value required to create a Verification Portal enrollment link on Claude Platform on AWS. There the call replaces `action_urls` and carries no request body:

```
POST /v1/user_profiles/{id}/enrollment_url
anthropic-beta: user-profiles-2026-08-18
```

The response includes the same `url` and `expires_at` fields that `action_urls` returns. The SDK and CLI versions are in the beta namespace: `client.beta.user_profiles.create_enrollment_url()` in Python, `client.beta.userProfiles.createEnrollmentURL()` in TypeScript, and `ant beta:user-profiles create-enrollment-url` in the CLI.